Members of an organization can submit their own skills or plugins for publication into the organization library, and a submission is sometimes withdrawn while it is still pending. When that happens ahead of any reviewer's decision, Claude's compliance activity feed (`GET /v1/compliance/activities`) logs an entry whose `type` is `org_library_submission_withdrawn`. To learn which version of the skill or plugin had been put forward, read that entry's `source_plugin_version_id` string.